**Why can't I create an Apple TV simulator from "Add simulator…" in Claude Code Desktop?**

*I opened the device list in the simulator pane, clicked Add simulator…, and found no Apple TV or Vision Pro option. Bug?*

That's expected. The **Add simulator…** item in the iOS Simulator pane's device list creates iOS simulators only. Make an Apple TV or Apple Vision Pro simulator with Apple's tools instead. On Xcode 27, create it in Device Hub. On Xcode 26 and earlier, use **Window > Devices and Simulators**. The pane, in public beta in Claude Code Desktop on macOS, can then test your tvOS or visionOS app on it, provided you have Claude Desktop v18.35363.0 or later and the matching tvOS or visionOS simulator runtime.